A team that already relies on an observability platform, the tool in which it examines traces of its software, can follow its Claude requests in that same place. Anthropic gave this as the reason for a generally available Claude Platform feature: Claude requests become traceable in the developer's existing tooling. The feature is named OpenTelemetry for the Claude Platform.